**Worked example: two calls with Claude Meetings**

Consider a team that uses Claude Meetings, the beta feature that Anthropic announced on November 12, 2026 for adding Claude to Google Meet calls. The team has two calls scheduled: a planning call for team members only, and a later call that outside guests will attend. Assume that the organization's settings allow Claude to join both.

*Before either call.* The organizer makes sure that everyone attending is okay with being transcribed. Anthropic asks users to do this before adding Claude to a call, and also before turning on auto-join. "Everyone" on the second call includes the guests, so the organizer checks with them too.

*The planning call.* The organizer adds Claude to the Google Meet call. Claude can now do the three things that Anthropic lists for the feature: write notes, answer questions, and build docs live with the team.

*The call with outside guests.* Here Claude behaves differently in one stated respect. It takes notes on the discussion, but it doesn't reply in the call chat. A team member who types a question to Claude in that chat should not expect a reply there while the call includes outside guests.

Across the two calls, note-taking and the transcription check stay the same. The presence of outside guests is what stops Claude from replying in the call chat.